# Interview question: three MCP requirements, one Claude integration

**The question.** "You're connecting Claude to Model Context Protocol (MCP) servers through the Messages API. Team A has a hosted issue tracker with a URL and wants its tools. Team B has a server that runs on the same machine over stdio. Team C wants a server's prompts and resources. What do you recommend for each?"

**A strong answer.** There are two options. The MCP connector, a beta feature (header `mcp-client-2026-11-21`), reaches remote MCP servers directly from the Messages API through the `mcp_servers` parameter, with no separate MCP client. The client-side MCP helpers in the Anthropic SDKs serve applications that manage the MCP client connection themselves.

- Team A fits `mcp_servers`. The server is remote, it is accessible by URL, and tool support is all that's needed.
- Team B needs the helpers, because local servers such as stdio servers are their territory.
- Team C needs the helpers too, even if its server has a URL. Prompts and resources are reasons to choose them, and so is wanting more control over the connection with the base SDK.

**Follow-up: "What do the helpers actually do?"** They convert between MCP types and Claude API types, which removes hand-written conversion code. The team installs both the Anthropic SDK and an MCP SDK for its language, such as the TypeScript MCP SDK.

**Follow-up: "What if all three teams write Rust?"** Team A's plan is unaffected: setting `mcp_servers` is how Rust code uses a remote server's tools. The recommendation for B and C no longer applies as given, because the Anthropic Rust SDK has no client-side MCP helpers. Helpers exist for Python, TypeScript, C#, Go, Java, PHP and Ruby.